**Owkin connector setup for Organization Owners**

The Owkin connector, which gives Claude access to Owkin's Pathology Explorer agent, is set up on Claude Team and Enterprise plans by an Organization Owner in four steps:

1. Navigate to Admin settings > Connectors.
2. Click "Browse connectors".
3. Click "Owkin".
4. Click "Add to your team".